**Sharing a Cowork prototype without emailing files**

*Every time I email the prototype HTML, half my reviewers end up commenting on an old copy. Can Claude Cowork give me something better to send?*

Ask Claude Cowork to publish the prototype as an artifact. Every reviewer and test participant then uses one link, in place of an emailed file that goes stale. A prompt like this also adds a visible version marker:

```
Publish that prototype as an artifact. Add a small "v2, v3" version stamp in the corner.
```

To refresh what people see at the link, re-run the skill that builds the prototype, or schedule that skill to run.